For a Claude Enterprise organization, the Analytics APIs are the programmatic way to report how people use Claude. Claude Enterprise organizations exist for using Claude apps such as claude.ai, so the reporting concerns members working in those apps. A program gets its credential first and then calls the API. In Claude Enterprise, an Enterprise Admin API key works with the APIs that its scopes cover. The Analytics APIs also have a second subject, which is Claude Code use.